**Q: I assumed a Server Card would list the server's tools so my client could skip `tools/list`. Where's the tools field?**

There isn't one, and that is intentional. SEP-2127 (MCP Server Cards, Final, created 2026-01-21) omits primitive definitions, meaning tools, resources and prompts, from the card, which is a static document describing a remote Model Context Protocol server.

MCP servers are dynamic. The primitives one exposes can vary by authenticated user, session, configuration, feature flags, deployment state and more, and a static document cannot reliably represent that. According to the SEP, there is currently no viable substitute for runtime listing with the logged-in user's identity. Your client should connect and call `tools/list`, `resources/list` and `prompts/list` to see what that user can actually access.